Greater equity in the fellowship application process is the benefit one nonprofit leader credits to a partnership with Anthropic. By her account, a 13-person team found more fellowship applications and reviewed each one more thoroughly, "strengthening our mission to support innovators using technology to make the world a better place." The speaker is Soomin Syd Kim, Project Director at Brian Impact Foundation.